To track down why a card does not display in Zoom Team Chat, a developer can check the card JSON payload against examples that are known to be good. A second technique is to strip the card back to a minimal version and restore its components incrementally. Both suggestions are made by the partner-built Zoom plugin for Claude, found in the anthropics/knowledge-work-plugins GitHub repository, whose team-chat skill gives them on its "Message Issues" page under the heading "Card Not Rendering".